**Q: Can I give all our Premium seats one usage credit cap and all Standard seats another? I've heard any Claude Team or Enterprise owner can do it.**

Only partly true: seat-tier spend limits exist on seat-based Enterprise plans only, not on Team plans. Such a limit applies to every user in that seat tier and governs usage credits, the paid usage beyond a seat's included limit.

As an Owner or Primary Owner of a seat-based Enterprise organization, select the "By group" tab, where you'll find Standard seats and Premium seats. Click the "..." icon beside the current limit and choose "Edit limit". Pick "Set dollar amount" and enter a figure, or click "Unlimited" to remove that tier's limit, then save with "Set limit".